Compaction on demand wins over compaction at a token threshold, the Claude API's other beta way to summarize older turns on the server, when an application has one of these needs:

- It has to control when compaction occurs.
- It cannot pause while a summary is being written.
- It must keep recent turns along with their thinking.

The threshold kind is meant for a different preference, which is letting the API manage context inside ordinary requests.